**About three consults: the break-even point for caching the advisor's prefix**

Roughly three consults is the point at which, according to Anthropic, caching starts to pay off for the stronger model that an executor calls through the Claude API's advisor tool (beta). The figure, given on May 13, 2026, applies to conversations in which the advisor is called multiple times. In the reference implementation for computer use, Anthropic sets 5-minute ephemeral caching as the default. The control is called advisor-side caching.